# Four claims compared: baselines and state variants in the claim-chart skill

Anthropic's claude-for-legal repository on GitHub includes a claim-chart skill, part of the litigation-legal plugin, that builds civil element charts. It starts from a baseline list of elements for each claim and surfaces state formulations for Delaware, New York and California. The table shows how the skill describes four claims. CACI and PJI numbers refer to pattern jury instructions.

| Claim | Baseline | State formulations |
|---|---|---|
| Negligence | 4 elements: duty, breach, causation, damages (Restatement (Second) of Torts § 281) | California: CACI No. 400, with negligence per se under CACI 418 when applicable. New York: PJI 2:10, whose proximate-cause language differs slightly. |
| Negligent misrepresentation | Restatement (Second) of Torts § 552: justifiable reliance, pecuniary loss | New York: contemporaneous privity, or a relationship "so close as to approach that of privity", per *Credit Alliance Corp. v. Arthur Andersen & Co.*, 65 N.Y.2d 536 (1985). |
| Fraud | 9 elements, often condensed to 5 | Delaware: 5 elements per *Stephenson v. Capano Dev.*, 462 A.2d 1069 (Del. 1983). California: CACI 1900, 5 elements with "justifiable" reliance. New York: pleading with particularity under CPLR 3016(b), and scienter as a distinct element. |
| Breach of fiduciary duty | Fiduciary duty, breach, damages | Delaware formulation, drawing on *Aronson v. Lewis*, *Cede & Co. v. Technicolor* and *In re Trados*. |

Of these four claims, fraud is the one for which the skill lists a variant in all three states. Fiduciary duty works differently from the rest, because the trigger is the entity and not the court. The skill regards Delaware's fiduciary-duty law as the most developed and tells Claude to default to the Delaware formulation for any Delaware-entity matter, regardless of forum.